**I enabled citations on web fetch and expected footnote markers or links in the text. What format do they really take?**

They arrive as structured data. After you set `"citations": {"enabled": true}` on the web fetch tool, a text block in Claude's Messages API response can carry a `citations` array. For a fetched text document, each entry has type `char_location`:

```json
{
  "type": "char_location",
  "document_index": 0,
  "document_title": "Article Title",
  "start_char_index": 1234,
  "end_char_index": 1456,
  "cited_text": "Artificial intelligence is poised to revolutionize healthcare delivery..."
}
```

`document_index` and `document_title` identify the document, `start_char_index` and `end_char_index` mark the character span, and `cited_text` holds the cited passage. Some text blocks have no `citations` array, so check for it before reading it.